**Was Asana testing its AI ideas with betas, and on what?**

Yes. At the time of Anthropic's customer story on Asana, the company was running beta programs for its AI implementation to explore three areas: custom workflows, proactive insights and process improvements. The story ties these betas to Asana's broader practice of cultivating customer relationships as strategic partnerships. In that approach, Asana shapes products collaboratively so that they achieve Asana's objectives and also lay the foundation for mutual long-term success, and the story says this approach extends to Asana's AI work, which uses Claude.